opensource@anthropic.com is the address for reporting abusive, harassing or otherwise unacceptable behavior in the community of the GitHub repository anthropics/claude-tag-plugins. Reports go to the community leaders responsible for enforcement. The repository's Code of Conduct states that all complaints "will be reviewed and investigated promptly and fairly." It also obliges all community leaders to respect the privacy and security of the person who reports an incident.